Noor has the Admin role in her company's claude.ai organization on a Team plan. She needs Claude to reach a monitoring API from the Claude Code cloud environment that the whole team shares, and she can't find a way to store the key there.

On Team and Enterprise plans, the Admin and User roles have limits on network secrets, the API keys stored outside a session's VM and attached by Anthropic's agent proxy. On her own environment, the **Add secret** button gives Noor a shorter form. For a shared environment she must ask an Owner.

The Owner goes to admin settings at claude.ai/admin-settings, opens the environment for editing from the **Cloud environments** page, and selects its **Network secrets** row. Owners both add and delete a shared environment's secrets from admin settings.